Getting a piece of postal mail opened and scanned is something a LegalZoom Virtual Mail account holder can request from Claude, provided the item is eligible. Eligibility is also the condition for archiving, organizing or securely shredding mail. Requests that involve the physical mail may require processing time. These actions, with those conditions attached, are described in the Claude Marketplace listing named LZ Virtual Mail.